An executive recruiter named Sam heard that the Claude add-in in Outlook asks permission past 25 emails. Then a long request clearly drew on about forty messages with no prompt at all, and he wants to know how.

The limit in Claude for Outlook applies per step, not per request. A step is one piece of code that Claude runs, and a request may involve several. In each step, Claude can list up to 25 emails from Sam's folders without asking, for instance the newest in a folder or those from one sender, and it can open emails it has already found. Across several steps the total can exceed 25 with no approval.

Emails that Sam selects in Outlook and the conversation he has open are readable without asking too, and they don't count toward the 25. Keyword or date searches do need approval, unless "Always allow mailbox search" is on.